**Won't the SDK create `/workspace` for me?**

*I'm containerizing a webhook handler for a Claude Managed Agents self-hosted worker and planned to skip the directory setup, since most libraries make their own folders.*

Don't skip it. Create the working directory on the handler host before the handler starts, and confirm that the user the handler runs as has write access to it. Anthropic's samples for these beta workers use `/workspace`, which the Python SDK receives like this:

```python
client.beta.environments.work.worker(workdir="/workspace")
```

On macOS, `mkdir` can't create `/workspace` because the root volume is read-only. Create `~/workspace` there and pass the full path that `echo ~/workspace` prints, since the SDK doesn't expand `~`.